**Can an MCP tool hand back JSON data, or am I limited to content objects like text and images?**

It can return JSON. The Model Context Protocol (MCP) lets a tool return structured content, which is a JSON value placed in the `structuredContent` field of the `tools/call` result. That field is distinct from the `content` array, where objects with a `type` such as `text` or `image` live.

Structured content is optional, so a result may not have it. A weather tool that answers with a single `text` content object describing the conditions in San Francisco, for instance, returns only text and has no `structuredContent` field.